For Claude to make wait calls while a slow tool runs in the background, the Messages API tools list needs one extra entry beside the ordinary tools. That entry has three fields: a type, a name and a `max_wait_seconds` value, which Anthropic's async tool loop tutorial sets to 600 through a Python constant.

```python
MAX_WAIT_SECONDS = 600

wait_tool = {"type": "wait_20261101", "name": "wait", "max_wait_seconds": MAX_WAIT_SECONDS}
```

This entry declares the async tools wait tool, named `wait`, of type `wait_20261101`.